A process engineer assigned to find why some molded clips cracked receives a report with a large suspect quantity and asks why it is not just the few clips on her desk. Under the NCR contract of Anthropic's claude-for-manufacturing plugin, a nonconformance report (NCR) must answer her in `scope_reasoning`, a required string explaining why this scope and not a narrower one. The contract says the reasoning is shown, never just the number. Whether a cause is a one-off or run-wide is treated as an explicit judgment with a stated assumption. The consuming skill, `root-cause-capa`, needs that judgment because a run-wide cause and a single-part cause point at different root causes. The engineer can read the stated assumption alongside `qty_suspect`, the field that holds the scope.